**I'm new to this and setting up Claude Managed Agents on my laptop with the TypeScript SDK. Do I have to paste my API key into the constructor?**

No, and for local development you are better off not hardcoding it. Call the constructor with no arguments:

```typescript
import Anthropic from "@anthropic-ai/sdk";

const client = new Anthropic();
```

In this form the SDK resolves credentials from your environment. It can use `ANTHROPIC_API_KEY`, `ANTHROPIC_AUTH_TOKEN`, or a profile created by running `ant auth login`.

An explicit option also exists, meant only for cases where you must inject one specific key:

```typescript
const client = new Anthropic({ apiKey: "your-api-key" });
```

Either client then gives you the Managed Agents calls under `client.beta`.